**Claude called `new_tab` with no arguments at all. Malformed call?**

It's correct: `new_tab` in the Claude API's browser use tool (`browser_toolset_20260801`) takes empty `input`. Open a tab, make it active, and return one `browser_state` block listing every open tab, with exactly one `tab_opened` state change that names the active tab:

```json
{
  "type": "browser_state",
  "tabs": [
    { "tab_id": "tab-1", "title": "Documentation", "url": "https://example.com/docs" },
    { "tab_id": "tab-3", "title": "", "url": "about:blank", "active": true }
  ],
  "state_changes": [{ "type": "tab_opened", "tab_id": "tab-3" }]
}
```

Add no text or image. From the active entry, the API writes `Created new tab with tab_id: tab-3, URL: about:blank. It is now the current tab.` for Claude.